Open SSH connections from Claude Desktop close, and work running on the remote host ends, when an administrator takes that host off the organization's allowlist. This behavior came with v19.28495.1 on 2026-12-15, an entry that also covered 19.28495.0. It matters for the timing of a removal, since active work on the host is affected. The managed setting that holds the list is `sshHostAllowlist`.